Pre-warming, a longer cache duration (TTL) and keep-alive requests are three prompt caching techniques on the Claude API that serve one gap: the slow first request after a quiet spell. Each of the three is billed. When proposing any of them, list its cost beside the seconds it saves, so the two can be weighed against each other.